**Briefing: mounting skills from S3 into a Bedrock agent's sandbox**

*Subject.* The `skills` list of the `anthropic_beta_bedrock_agent` resource in the Anthropic Terraform provider names folders of skills available to a Managed Agents agent on Amazon Bedrock. Each entry can use one of two optional attributes, `s3_mount` or `sandbox_path`. This briefing covers `s3_mount`, whose three fields are all optional: `s3_uri`, `mount_path` and `region`.

```terraform
skills = [{
  s3_mount = {
    s3_uri     = "s3://bucket/folder/{session_id}/"
    mount_path = "/mnt/skills"
    region     = "us-east-1"
  }
}]
```

*Where the folder comes from.* `s3_uri` has the form `s3://bucket/folder/` and includes one or more folder names. The bucket has to be a general purpose bucket, identified by its name and not by an access point alias. `region` is the bucket's AWS Region, such as `us-east-1`.

*Per-session folders.* A folder name may be the template variable `{session_id}`. Those characters are sent as written, and the service substitutes each session's own ID when that session is created. The URI's limit of 1024 characters is counted with any `{session_id}` filled in.

*Where the folder appears.* `mount_path` is the location of the mount inside the sandbox. It is a path under `/mnt/` built from letters, digits, `.`, `_`, `-` and `/`. A segment is the text between two `/`, or the text after the last `/`, and no segment may be empty, "." or "..". The path cannot end in `/`. It can run to 1024 characters in total and 255 characters in each segment.

*Excluded locations.* `/mnt/workspace` and `/mnt/memory` cannot serve as the mount path, and neither can anything under them.